**Q: New to this. What are the three things I pass to `@tool` in the Python Claude Agent SDK, and do I have to write JSON Schema by hand?**

A custom tool is an async function with the `@tool` decorator on top, and the decorator takes these arguments in order:

1. **Name:** the name the model sees, such as `"search_company_news"`.
2. **Description:** text that tells the model when to use the tool.
3. **Input schema:** the inputs the tool accepts and their types.

```python
@tool(
    "search_company_news",
    "Search recent news coverage about...",
    {"company": str, "topic": str},
)
```

Hand-written JSON Schema isn't needed for a tool like this one. The dictionary `{"company": str, "topic": str}` is converted to JSON Schema automatically.